**Worked example: checking telemetry settings before moving self-hosted Claude Managed Agents from 0.18.0 to 0.20.0**

An operator runs release 0.18.0, exports traces, and finds that the server's environment also sets `OTEL_LOGS_EXPORTER`, the variable that selects an exporter for the server log. It has never done anything, because 0.18.0 ignores it. Release 0.20.0 honors it, so the operator has to decide what the new release's settings should say.

**Case A: the value is `otlp`.** On 0.20.0 the server starts and sends its log to the OpenTelemetry collector. Lines in that log can identify people. If the operator wants the server log exported, the value stays. Otherwise the variable should be unset.

**Case B: the value is `console` or `none`.** Both are accepted, and the server starts. The guidance is still to unset the variable unless log export is wanted.

**Case C: the value is anything else, such as a misspelling of `otlp`.** Release 0.18.0 ran with it because the variable was ignored. Release 0.20.0 doesn't start. The operator either unsets the variable or replaces the value with `otlp`, `console`, or `none`.

This operator wants traces only, so the variable is removed from the new release's settings.

Keeping trace export on raises one more check. In 0.20.0 the server forwards `tracestate` from the caller alongside `traceparent`. The operator's agents use an MCP server that rejects unknown headers, so `tracestate` is added to the headers it allows. A model gateway with that policy would need the same change.